**Q: I've been poking around `mongodb_on_cma` in claude-cookbooks and can't find anything that imports `self_hosted_sandbox/`. Am I missing something?**

Nothing imports it, because it is not a Python module. The `self_hosted_sandbox/` directory is the Docker image for Path B of Anthropic's "Fraud Review Agent with MongoDB Atlas and Claude Managed Agents" cookbook, which covers three ways to connect MongoDB to an agent. Path B uses a self-hosted sandbox with `pymongo` installed inside it. On that path the agent queries MongoDB from `bash`, and the MongoDB credential, `MONGO_URI`, is an ordinary environment variable of the container.